**Two cofounders talk through moving from Claude Ultra to Claude Team**

Dana's Ultra plan sends monthly Claude API credits to the company's Claude Console organization. She and Wen are deciding whether to switch to Team.

**Wen:** If we upgrade on Monday, does the Console organization stay connected?

**Dana:** No. Upgrading from Max or Ultra to Team ends the link to the old plan. After Team has been active for 7 days, one of us can claim the team's credits as a Team owner.

**Wen:** We'd start with two Premium seats and two Standard seats. At $100 USD and $20 USD each, that pools to $240 USD. Does the usage tier move?

**Dana:** A linked organization sits at Start or higher, and the floor becomes Build once monthly credits are over $200 USD. My $200 USD from Ultra isn't over that line, but $240 USD is. Those floors are the whole effect: claiming changes nothing else about the tier, and these credits don't count toward reaching a higher one.

**Wen:** Suppose we hire mid-month.

**Dana:** The new seat shows up in the next billing month's credit. A seat we remove stays on the plan until renewal, and the credit might be smaller afterward. However many people we add, the pool tops out at $500 USD.

**Wen:** And if we drop Team entirely?

**Dana:** Canceling, getting a refund, or downgrading to an ineligible plan such as Pro all stop new credits when the plan ends. Whatever the organization already holds stays spendable until it expires.